**Q: Can a Claude support chatbot do things for customers, or only answer FAQs?**

It can act as well as answer, through tool use. With client-side tool use, Claude signals that a tool you defined should be called with particular arguments, and your application carries out the work. In a customer support chatbot, you can use this to look up a customer's information, fetch the details of an order, and cancel an order on the customer's behalf.

The effect is that live data becomes part of Claude's replies, which gives customers a more personalized and efficient experience. The approach is laid out in the tool use customer service agent recipe at https://platform.claude.com/cookbook/tool-use-customer-service-agent.